**I'm reviewing a pull request that turns off Claude's thinking. What justification should I expect from the author?**

Look for one of two reasons. The first is a measurement: the task is short, the author ran it at `low` effort, and it was still too slow. A guess about latency isn't enough, because lower effort is the better first step. The second is compatibility: the code was built and tested with no thinking, and it stays that way until someone can test it again, which makes it a temporary choice.

Also check that the task has few steps, since quality falls on multi-step work with thinking off. The change works only on the Messages API and on models that allow it, such as Claude Sonnet 5.5 and Claude Haiku 5.5.